Claude Enterprise cost and usage reports, as of December 22, 2026, show some costs while the month is still under way, where previously those costs appeared after the month closed. The amounts are not new charges. One effect is that totals for November and December 2026 can exceed the totals in reports saved earlier. Request both months again, and replace the saved rows with the fresh ones.